The Zoom Meeting SDK join path needs two things, according to the `build-zoom-meeting-sdk-app` skill in the partner-built Zoom plugin of anthropics/knowledge-work-plugins: an SDK signature and an SDK join call. The signature is a JWT signed with the SDK Secret. The skill also states that the `join_url` from Zoom's REST API is not a Meeting SDK join payload, so it cannot stand in for those two pieces.